**Q: What does Brex's head of AI say matters most to customers when AI comes up? I'd have guessed accuracy.**

It is data privacy, according to David Horn, who leads AI at Brex. In Anthropic's customer case study on the company, he said: "When I talk with customers about AI, data privacy is always their first concern—it's the critical foundation we have to address before we can even begin discussing capabilities." Horn raised this while explaining what Brex, which uses Claude in Amazon Bedrock for spend management, values in Anthropic. In his words, "What we've valued about Anthropic is not just their powerful models, but how they've positioned them for enterprise needs."